**Briefing: how demand-intake handles timing, history and delivery**

The demand-intake skill in Anthropic's litigation-legal plugin (claude-for-legal repository) always asks eight core questions before a demand letter is drafted: demand type, parties, triggering event, legal or contractual basis, desired outcome, deadlines, prior outreach and distribution. The demand type is recorded as `payment`, `breach-cure`, `cease-desist`, `employment-separation`, `preservation` or `other`. This briefing concerns the last three questions.

**Deadlines.** Two are recorded. The first is external and drives the demand, for example a statute of limitations, an ongoing harm window or a business event. The second is the compliance deadline, meaning how long the recipient is given. It comes from the response window chosen in "Posture for this matter", the step asked before the core questions, and it does not fall back to a practice-level default.

**Prior outreach.** The skill asks whether the issue has been raised informally, and if so when, by whom and in what form. It asks whether any response has arrived and why escalation to a demand letter is happening now.

**Distribution.** The delivery method must be asked, since no practice-level default exists for it. The signer is carried over from the posture step. Copies may go to internal stakeholders, to counsel, and to the insurance carrier if the user is tendering pre-demand under the practice's tender-timing rule.

Because the compliance deadline and signer both come from the posture answers, which sit in a `## Posture` section ahead of `## Parties`, the skill tells Claude to ask again whenever the user leaves one of those answers blank.